**My SDK has a handy function that builds error tool results for Claude. Can I call it and then tack `status` onto the block?**

Not if the function sets `is_error`. On the Claude Messages API, a single `tool_result` block can't have both `status` and `is_error`. `status` is the field that async tools use, for example `"running"` for a slow call whose final result comes later.

When a helper fills in `is_error` for you, skip it and build the block yourself. The Rust SDK's `error_result()` is one such helper. A hand-built block for a failed call looks like this in Python, with `status` and no `is_error`:

```python
{
    "type": "tool_result",
    "tool_use_id": tool_use_id,
    "content": "Missing input: package",
    "status": "failed",
}
```